**I use Kustomize and assumed Helm plays no part in updating our Claude Enterprise MCP tunnel. How do my edited values reach the cluster, then?**

Helm still does one job: it renders the chart. After editing `values.yaml`, run this from the directory that holds that file, filling in the chart version and digest that you verified:

```bash
helm template mcp-tunnel \
  oci://us-docker.pkg.dev/anthropic-public-registry/charts/tunnel:<chart-version>@<chart-digest> \
  -n mcp-tunnel \
  -f values.yaml > rendered.yaml
```

The output lands in `rendered.yaml`. Deploy it with Kustomize, or with `kubectl apply -f rendered.yaml`, since the rendering step is the same for both. Afterward, follow the rollout with `kubectl -n mcp-tunnel rollout status deployment/mcp-tunnel`. If your install has another install name, use it in place of `mcp-tunnel` throughout.